A site reliability engineer, Kofi, spends part of each shift on multi-step automated jobs. He needs to create them, start them, check on them, pick one up again and see past runs. He asks whether the assistant his team is considering has a tool for each of those steps.

The Elastic Cloud Serverless plugin for Claude lists five workflow tools under the `platform_core_` prefix:

```
platform_core_generate_workflow
platform_core_execute_workflow
platform_core_resume_workflow_execution
platform_core_get_workflow_execution_status
platform_core_list_workflow_executions
```

The names line up with Kofi's list: generate, execute, resume an execution, get an execution's status and list executions. The Claude marketplace listing names orchestrating workflows among the things users can do after connecting Claude to an Elastic Cloud Serverless project. These five tools are distinct from the plugin's seven other workflow tools, which use the `platform_workflows_` prefix.